`"content"` is a value of `traces.content_mode` on a Claude API telemetry destination. Spans exported to the OpenTelemetry collector in this mode include everything that `metadata_only` provides (identifiers, timing, status, token counts and similar metadata) and add message and tool content. The mode is unavailable to an organization with a data-handling restriction, such as under HIPAA. For such an organization the API exports metadata alone, even when a destination is already set to `content`.

```json
{ "traces": { "content_mode": "content" } }
```